`amazon-bedrock-invocationMetrics` is a streaming event that the Amazon Bedrock API can return. With the `0.x` versions of the Anthropic Python SDK, code iterating over a Bedrock stream received it, because those versions yielded every streaming event that Bedrock sent. From v1 the SDK skips streaming events that it does not recognize, so this event no longer reaches application code. It is the only event known to be affected by the change. Anthropic asks anyone who made use of it to open an issue.